Olivia changed how a helper in Anthropic's Rust SDK builds a request, and every existing test still passes. Her reviewer asks what proves that the new behavior works.

The passing tests may prove little, because the generated tests for API methods in anthropic-sdk-rust only check shapes against the mock server. The repository's `CLAUDE.md` says a behavior test for hand-written code goes in a hand-written file.

Under its testing rules, a behavior change comes with a test that fails before the change and passes after it. Both sides of a guard are tested. Behavior is tested through the public API with HTTP mocked, and for code that shapes a request, the test asserts on the wire request: method, path, headers and body. Olivia's change shapes a request, so her new test checks those four parts and fails on the old code.